**When slow tests finish, is the late result sent by itself, or with the earlier messages? Python, please.**

With them. In a three-request async tool exchange on the Claude API, the third request carries the whole history, which your loop has built one request at a time. `toolu_01` appears with two results: first `running`, then a final one that needs no `status`. The last `user` message also answers the `wait` call, `toolu_02`. Use the latest version of the Python SDK.

```python
import anthropic

client = anthropic.Anthropic()

response = client.messages.create(
    model="claude-opus-5-6",
    max_tokens=1024,
    tools=[
        {
            "name": "run_tests",
            "description": "Run the test suite of one package. A run takes minutes.",
            "input_schema": {
                "type": "object",
                "properties": {"package": {"type": "string"}},
                "required": ["package"],
            },
        },
        {"type": "wait_20261101", "name": "wait"},
    ],
    messages=[
        {
            "role": "user",
            "content": "Run the tests of the api package and tell me what failed.",
        },
        {
            "role": "assistant",
            "content": [
                {
                    "type": "tool_use",
                    "id": "toolu_01",
                    "name": "run_tests",
                    "input": {"package": "api"},
                }
            ],
        },
        {
            "role": "user",
            "content": [
                {
                    "type": "tool_result",
                    "tool_use_id": "toolu_01",
                    "content": "Started job 12. The tests are still running.",
                    "status": "running",
                }
            ],
        },
        {
            "role": "assistant",
            "content": [
                {"type": "text", "text": "The tests are running."},
                {"type": "tool_use", "id": "toolu_02", "name": "wait", "input": {}},
            ],
        },
        {
            "role": "user",
            "content": [
                {
                    "type": "tool_result",
                    "tool_use_id": "toolu_02",
                    "content": "A result arrived.",
                },
                {
                    "type": "tool_result",
                    "tool_use_id": "toolu_01",
                    "content": "227 passed, 1 failed: test_login",
                },
            ],
        },
    ],
)

for block in response.content:
    if block.type == "text":
        print(block.text)
```

In this example, the response from `claude-opus-5-6` reports which test failed.